Elif manages a team that has Claude Code inspect its pull requests several times a day, and she tracks how many tokens those inspections consume. She asked whether any release had made them cheaper to run.

One had. The team's inspections use the `/code-review` workflow, and Claude Code 2.1.196 restructured part of it. The workflow previously had five cleanup finders; that release merged the five into one. According to the changelog, the merge cut token usage by roughly 25%. That figure is approximate and is the changelog's own claim, so Elif should read it as "about a quarter" and not as an exact saving on each review.

The command her team types is still:

```
/code-review
```

To get the single merged finder, the team needs Claude Code 2.1.196 or a later version.